**Q: Two setup questions from a newcomer to Claude Code in VS Code. Will Claude use my project's Python environment? And since we go through a third-party provider, can I stop the sign-in prompts?**

Yes to both, through two startup settings of the Claude Code VS Code extension.

For Python, `claudeCode.usePythonEnvironment` activates the workspace's Python environment when running Claude. Its default is `true`, so it is already on, but it requires the Python extension in VS Code.

For sign-in, `claudeCode.disableLoginPrompt` skips authentication prompts and is intended for third-party provider setups like yours. Its default is `false`, so you need to turn it on yourself. Search VS Code's settings for either full name to change it.